A robotics lab wants an agent to run simulation scripts on its own cluster. The lab's engineer starts sketching the work as he imagines it: write the loop that drives the model and decides the next step, host that too, and expose an endpoint that accepts incoming commands.

A `self_hosted` environment in Claude Managed Agents asks for less. An environment is the configuration a session runs against, and setting `config: {type: "self_hosted"}` moves only tool execution to the lab's side. The `bash` tool, file operations and code run in a container the lab controls. The agent loop stays on Anthropic's side, so the engineer does not build or host it.

The link between the two is a worker that polls outbound from the lab's infrastructure. The lab controls egress itself, since the `networking` block does not apply, and resource mounts and memory stores behave differently than in a cloud environment.